**I tried a different `organization_id` on a second apply of our EFS bucket Terraform and it stopped. Can I just force it?**

Don't. The Enterprise Frontier Safeguards (EFS) role names contain 20 characters derived from `organization_id`, `user_profile_id` and `bucket_name`. Changing either ID stops the apply with an explanation. Forcing it replaces the IAM roles, and once "Test setup" has passed in the Claude Console, Anthropic can then no longer reach your bucket.

Reapply with the same region and the same values. Only two inputs may move: `review_expiry_days`, and `transcripts_expiry_days` if Anthropic gives you another number. Apart from that, leave the bucket configuration, bucket policy, key policy, roles and role policies unedited.